The Avanquest PDF API Extension, an MCP (Model Context Protocol) server that lets Claude Desktop use the Avanquest PDF API, includes tools for manipulating PDF files and their pages. Six such tools appear on its Claude marketplace listing:

```
pdf_merge
pdf_split
pdf_compress
pdf_delete_pages
pdf_rotate
pdf_resize
```

The listing's feature description mentions merging and splitting files, compression and page editing among the things the plugin does.